# Community and Verified: two levels of review in the Claude connector directory

Anthropic labels the MCP (Model Context Protocol) servers in the Claude connector directory as either Community or Verified. The labels correspond to two levels of review.

The Community path is where a submission begins. On receiving a server, Anthropic checks it for policy compliance with an automated scan. By default it approves the server as a Community connector, and publishing is then left to the author.

Verified review may come afterward for some listings. Anthropic may escalate those flagged as highly useful to Claude users, and whether to escalate is assessed automatically. Compared with the default approval, Verified review is higher touch and takes longer, and it includes a functional test that reviewers run on each of the connector's tools.

A Community listing is not held to a lower standard. The criteria in the connector pre-submission checklist bind every server in the directory under either label. A Community server, like a Verified one, must keep read and write operations in separate tools, give every tool a `title` and the applicable `readOnlyHint` or `destructiveHint`, and keep tool names to 64 characters or fewer.

For the people who install a connector, the label serves as a quality signal. It does not change tool execution: a tool behaves identically whether its listing reads Community or Verified. One capability does depend on the label, because a directory connector's MCP App can offer embedded websites and entry points only under a Verified listing.